**Q: I figure there's no point logging the solicitations we pass on. Once we've said no, they're done, aren't they?**

Usually they come back. The `opportunity_sources.md` reference in the grant-rfp-writer skill, part of Anthropic's Small Business plugin, says nearly every solicitation recurs annually. The skill's pipeline record, which tracks every opportunity ever touched, has a No-bid state for opportunities that were declined, stored with the reason. The reference calls those no-bid reasons "the most valuable column in the table." When the solicitation returns, the reasoning is already written down, so next year's decision takes ninety seconds instead of an evening.